**Two starting points compared: one broad Agent Skill or three narrow ones**

An Agent Skill on Claude Platform is a directory of instructions built around a `SKILL.md` file. Imagine two teams equipping Claude for the same sales work.

**Team A writes `sales-operations` on day one.** One multipurpose Skill handles everything. Its description has to cover a lot of ground, which invites a coexistence conflict, the situation in which adding a Skill degrades others. If evaluations reveal such a conflict, the remedies are to narrow the descriptions or to consolidate the Skills that overlap. If trigger accuracy falls, meaning the Skill activates on the wrong queries or stays silent on the right ones, the team updates its description or instructions.

**Team B writes three Skills:** `formatting-sales-reports`, `querying-pipeline-data`, and `updating-crm-records`. Each serves a single workflow. This is the recommended start for enterprise teams, with consolidation into role-based bundles postponed until patterns show up across the organization.

Team B's approach has a cost to watch. The name and description of every loaded Skill compete for attention in the system prompt, and when too many are active, Claude might choose the wrong Skill or overlook a relevant one altogether. Team B therefore uses its evaluation suite to measure recall accuracy as it adds Skills, and it adds no more once performance degrades.

**Where the paths meet.** Team B may also end up with `sales-operations`, but on a condition: the merged Skill replaces the three narrow ones only when its own evaluations confirm that it performs equivalently to them. Team B has three individual Skills to compare the merged one against.